**Detecting failures in scripts that use MCP Inspector clients**

A script that handles errors from `mcp-inspector --cli` looks at the exit code and at one line of JSON on stderr, an envelope with named `code` values. That logic carries over to the Inspector's connect-once client, because its failures use an identical envelope, identical exit codes and identical `code` names, also on stderr. The client in question is `mcpdo`, which ships as an experimental tool in `@modelcontextprotocol/inspector`.